Half-finished meeting summaries keep landing in a sales team's shared folder. The tool that writes them uses Managed Agents, and its logs show `stop_reason.type` as `"end_turn"` for each bad file, so the developer assumed those turns completed.

That value doesn't settle the question. In Managed Agents (beta on the Claude API and Claude Platform on AWS), a safety classifier can refuse a turn, after which the session goes idle and emits a `session.status_idle` event. On a refused turn, `stop_reason.type` on that event can still be `"end_turn"`. A handler that reads only this field can file a refusal as a success.

Before saving a summary, the tool should read `stop_details.type` on the same event as well. If either `stop_details.type` or `stop_reason.type` equals `"refusal"`, the turn was refused and the partial text should be discarded.